The owner of a regional insurance agency watches his brokers lose hours to repetitive chores while clients wait for answers. He wants an example of a company in his own line of business that has put an AI model to work on those two problems.

Anthropic's guide to Claude for the financial industry points to a case study titled "Newfront modernizes insurance experiences with Claude." Newfront is described there as a modern insurance brokerage. According to Anthropic's summary, Newfront uses Claude for two things: automating tedious insurance tasks, and providing instant support to its 20% market share of US unicorn startups.

Those two uses match the owner's concerns, the repetitive work and the waiting clients. The 20% figure describes Newfront's share of US unicorn startups, as Anthropic reports it, and is not a measure of time saved. The full case study is linked from the guide's resources.